The 3D CAD Converter plugin for Claude, which converts 3D and CAD (computer-aided design) files on a Windows PC, is made up of two components according to its marketplace listing. The first is Cad Converter, which the listing marks as running on the user's computer. The second is contenta-cad, which converts 3D CAD and mesh files.